# Worked example: one NVDA session in Claude Code

Priya uses NVDA on Windows and has turned on Claude Code's screen reader mode, which prints the interface as flat, labeled text. She set the variable in PowerShell before starting Claude Code:

```powershell
$env:CLAUDE_AX_SCREEN_READER = "1"
```

The first line she hears is `[Screen Reader Mode: on via env]`.

**Switching modes.** She types `/plan` to enter plan mode and hears no announcement of the change. That silence is a known limitation: permission mode changes made through a command go unannounced. Later she presses `Shift+Tab` to cycle permission modes, and this time Claude Code announces where she landed, `[accept edits on]`, a single time.

**Listening for cost.** After several replies she notices that no cost figure has followed any of them. Claude Code doesn't give per-turn costs in this mode. Her account shows costs, so when she exits, the summary labeled `Cost:` is where she hears them.

**Reporting a real problem.** Suppose a different behavior fails with NVDA. She goes to the Claude Code issue tracker, https://github.com/anthropics/claude-code/issues, opens an issue, and mentions NVDA in the title, since the assistive technology belongs there. The same route applies to trouble with a magnifier or a terminal. Her report follows this outline:

```text
Title: NVDA: <short description of the problem>

Operating system: Windows
Terminal application: Windows Terminal
Assistive technology: NVDA, version <her installed version>
```

Those lines supply what a report should include: the operating system, the terminal application, and the assistive technology's name and version.